**Legacy ZDR**, the label for a Legacy Zero Data Retention arrangement, blocks one action in the Claude Console: an existing workspace on Legacy ZDR can't have the **Enterprise Frontier Safeguards** card selected. An organization with such an arrangement that wants the beta Enterprise Frontier Safeguards on Claude Models on Google Cloud (Anthropic managed) therefore creates a new workspace and picks the card while creating it.